A staff engineer is regularly named as a reviewer on proposed documentation edits in his team's GitBook site. He already works with Claude all day and asks whether he can go over those proposals from there.

The GitBook plugin in the Claude Marketplace has a skill for the reviewer's role, cr-review. According to its listing, it reviews GitBook change requests from the agent through the GitBook MCP server. The plugin's Gitbook connector connects to mcp.gitbook.com.

The listing describes cr-review as the reviewer-side companion to cr-create. The cr-create skill is the authoring side over the same operations: it creates a change request, pushes content and requests reviewers. So when a writer on his team authors a change request with cr-create, cr-review is the matching skill for the engineer who has to examine it.